**Q: I'm new to slide design. How is Claude supposed to choose colors when it builds a presentation with the pptx skill?**

Anthropic's pptx skill, in the anthropics/skills repository, tells Claude to pick a bold palette informed by the content and not to default to generic blue. It gives a test: if the colors could be swapped into a completely different presentation and would still "work," the choices aren't specific enough.

Proportion is the second half of the advice. One color should dominate, carrying 60-70% of the visual weight. It is joined by 1-2 supporting tones and one sharp accent. The skill says never to give all colors equal weight.